**The life of one custom tool call in Claude Managed Agents**

A custom tool is one declared under `tools.custom` in the `anthropic_beta_agent` resource of the Anthropic Terraform provider. The client executes such a tool, while the server makes the permission decision for each call. A single call unfolds in the following order.

**First, the server evaluates the policy.** The tool's `permission_policy` is checked by the server on every call.

**Second, the decision is reported.** The call has an `agent.custom_tool_use` event, and the `evaluated_permission` field of that event holds the outcome. From this point the sequence splits three ways.

**If the decision is allow,** the client runs the tool and then sends `user.custom_tool_result`.

**If the decision is ask,** a confirmation comes before any execution. The client answers with `user.tool_confirmation`, naming the event id. Only if it allowed the call does the client go on to run the tool, and it then sends `user.custom_tool_result` for that same id.

**If the decision is deny,** the client leaves the tool unrun. The server closes the call itself with an error result, and the agent continues. A result that the client sends for that id anyway has no effect.

Counted in client messages, an allowed call needs one, the result. A call that was asked about and then allowed needs two, the confirmation followed by the result. A denied call needs none, because the server supplies the error result that ends it.